**What does "thinking blocks cannot be modified" mean after a tool call?**

*My first request to the Claude API works and Claude asks for a tool. The follow-up comes back as a 400 complaining about thinking blocks. What is it telling me?*

Check whether the 400 is an `invalid_request_error` with this text in its message:

```text
`thinking` or `redacted_thinking` blocks in the latest assistant message cannot be modified
```

When that error appears as you continue a conversation after a tool call, your application changed the assistant's thinking blocks before returning them to the API. These are the `thinking` or `redacted_thinking` content blocks in Claude's most recent message. Look at the code that runs between receiving that message and building the follow-up request, because the alteration happens on your side. The assistant message has to go back unchanged.